An accountant picked the first option he saw when he began speaking with Claude on his desktop computer, and after a week he'd like Claude to sound different. Claude's voice mode offers several voices when it is first started, and the choice can be changed later.

On the web and Claude Desktop, he goes to Settings > Capabilities and scrolls down to Voice settings. If Voice isn't there, he goes to Settings > General instead. He then selects his preferred voice from the options. Clicking an option plays a preview, and clicking it again stops the preview, so he can compare several before settling.

One detail matters if he also talks with Claude in Spanish: each language has its own voices. Languages other than English are in beta in voice mode.